Error collection for fine-tuning Claude on legal documents means gathering summaries that came out inadequate. Three kinds of failure serve as examples of what to look for: critical legal details that were left out, context that was misunderstood, and legal terminology that was inappropriate. These cases become the basis of the custom dataset on which the model is later retrained. Fine-tuning itself is currently limited to Amazon Bedrock.